A contractor named Tomás inherited an administration toolkit for a publishing house's Claude organization. The toolkit authenticates with an Admin API key, and he plans to extend it to add and remove automated identities in workspaces. He wonders whether the existing credential will carry over.

It will not. In the Claude API's beta organization API, the five Service Account Workspace Member endpoints (List, Create, Get, Update and Delete, under `/v1/organizations/workspaces/{workspace_id}/service_accounts`) all require an OAuth access token with the `org:admin` scope. Admin API keys are not accepted by any of them. The rule has no exception for read-only calls: List and Get need the same token as Create, Update and Delete.

Tomás therefore has to add OAuth support to the toolkit. He can obtain a token with `ant auth login --scope org:admin`, or through a workload identity federation rule.